**Per-session sandboxes and the stop signal**

A polling loop for a Claude Managed Agents (beta) self-hosted environment can start a sandbox for each claimed work item and continue to the next item right away. In that design, posting the stop signal at the end of the session's work is the job of the worker running in the sandbox. `ant beta:worker run` posts it, as does `EnvironmentWorker`'s `handle_item()` (TypeScript: `handleItem()`; Go: `HandleItem()`). The SDK work poller should not post it when the loop body finishes, so disable its automatic stop: Python `auto_stop` to `False`, TypeScript `autoStop` to `false`, Go `AutoStop` to `param.NewOpt(false)`.